**Code review: approval handling beside the Managed Agents tool runner (TypeScript)**

The pull request adds a custom tool to a Claude Managed Agents session and executes it with the beta session tool runner from `@anthropic-ai/sdk`. The job runs nightly with nobody watching. These are the submitted fragments:

```typescript
import { betaZodTool } from "@anthropic-ai/sdk/helpers/beta/zod";
import { z } from "zod/v4";

const runTests = betaZodTool({
  name: "runTests",
  description: "Run the test suite",
  inputSchema: z.object({ test_path: z.string() }),
  run: async () => "All 42 tests passed.",
});

// inside the event loop's switch
case "agent.tool_use":
case "agent.mcp_tool_use":
  if (event.evaluated_permission === "ask") {
    await client.beta.sessions.events.send(session.id, {
      events: [{ type: "user.tool_confirmation", tool_use_id: event.id, result: "allow" }],
    });
  }
  break;
```

**1. Name mismatch.** The agent declares this tool as `run_tests`. The `name` given to `betaZodTool` must be identical, so rename it. The two imports are correct.

**2. Blanket approval.** An `"ask"` value means the call is paused for our decision, which happens under `always_ask` or when `auto` made no determination. Approval logic is ours to write, whether it asks a person or applies a rule. This run is unattended, so the confirmation should carry `result: "deny"`.

**3. Missing case.** Custom tool calls arrive as `agent.custom_tool_use`, carrying `name`, `input` and `evaluated_permission`, and that last field governs whether the tool gets run. The runner never sends confirmations, so add `case "agent.custom_tool_use":` to this branch. Keep the execution in the runner.

**4. SDK version.** Upgrade to the latest SDK before merging. Once we start denying calls this matters directly, because an older runner can still run a denied one.